Turning a vague area of interest into a rigorous project ready to execute is done through a chain of documents. A Problem Ideation Document (Skill 1) comes first, followed by a Risk Assessment Matrix (Skill 2), an Impact Assessment Document (Skill 3), a Parameter Strategy Document (Skill 4), a Decision Tree Map (Skill 5) and an Adversity Playbook (Skill 6). A Problem Inversion Analysis (Skill 7) is written only when needed, and an Integrated Project Plan with Communication Materials (Skill 8) closes the chain. Skill 9 of the scientific-problem-selection skill in Anthropic's Bio-Research plugin defines this sequence.